An automated dependency bot proposes bumping a veterinary-scheduling app's `anthropic` Python package to 2.0.0. The reviewer sees a one-line change and assumes that the traffic to Claude stays identical.

The bump changes the API version. Earlier Anthropic SDK and CLI versions sent `anthropic-version: 2023-06-01` with every request, whereas the new major versions, such as Python 2.0.0 and `ant` CLI 2.0.0, send `2026-10-21`. Their Amazon Bedrock and Google Cloud clients do the same. That version's breaking changes come along: `temperature`, `top_p`, `top_k`, and the old response field names are gone from the SDK types and from the CLI's flags and output. The upgrade should be released together with the matching code fixes.

On Amazon Bedrock, `2026-10-21` is available only for Claude 4.7 and later models. Calls to a model numbered 4.6 or lower there should stay on the current SDK version.